Two colleagues at a freight company ask Claude the same question about shipping costs through the Databricks connector. Henrik gets figures from the cost table. Amara, who joined last week, finds that Claude can't reach that table for her, and she wonders whether her connector is broken.

A likely explanation is governed access. When a user signs in to Claude's Databricks connector with their own Databricks account, Claude can only access the data and execute the functions that this account has permission to use in Unity Catalog. If Amara's account lacks permission for the cost table, Claude working on her behalf lacks it too, whatever Henrik's account can see. The rule applies equally to Unity Catalog functions, the custom Python or SQL functions an organization creates. The thing for Amara to check is what her Databricks account is permitted to use in Unity Catalog.